Snow reports for a ski resort's lift-status board come from a Python module that annotates its results with a `Completion` type, imports `HUMAN_PROMPT`, and calls `client.completions.create()`. The developer wants to move to `anthropic` 1.x and wonders how much of the module will survive.

All three pieces belong to Text Completions, the older interface that sent a single prompt string to `/v1/complete`. Version 1.x of the `anthropic` Python SDK removes the `client.completions.create()` method, the `Completion` types, and the `anthropic.HUMAN_PROMPT` and `anthropic.AI_PROMPT` constants. Switching to the `AnthropicBedrock` client is no way around this, since the removal applies there as well. Each call is rewritten with the Messages API:

```python
message = client.messages.create(
    model="claude-opus-5-6",
    max_tokens=256,
    messages=[{"role": "user", "content": "Write today's snow report."}],
)
```

A retired model such as `claude-2.x` returns a 404 on any SDK version, so a pin like that also needs replacing.